Some activity entries were attached to the wrong sales opportunity in Zoom, and a sales enablement specialist wants a cleanup job that finds and removes them. His first try requested only a viewing permission, whose API list has nothing for removal.

The Zoom plugin's reference file `classic-scopes.md` (in anthropics/knowledge-work-plugins) points to `iq_deal:write` and `iq_deal:write:admin`, classic OAuth scopes in the Zoom IQ group described as "View and manage deal activities". A scope is a named permission tied to certain APIs. These two cover List deals, Get deal information and Get deal activities, which help locate the stray entries, and they add Delete activity from the deal, which removes them. That delete call is the only write API listed for either scope; nothing for creating or editing deals appears. Deprecated versions of all four APIs are listed too.